Get Service Account Workspace Member, part of the Claude API's beta organization API, retrieves a single service account workspace member. The path carries two parameters, `{workspace_id}` for the workspace and `{service_account_id}` for the service account:

```
GET /v1/organizations/workspaces/{workspace_id}/service_accounts/{service_account_id}
```

Access depends on an OAuth access token with the `org:admin` scope. Admin API keys cannot be used with this endpoint.